**Q: In my browser driver's `close()`, I shut down my backend and then call the parent's `close()` at the end, as I usually do for cleanup. Is that right?**

Reverse the order. In a driver for the Anthropic Python SDK's browser toolset, meaning your subclass of `BetaAbstractBrowserToolset20260801`, `super().close()` should come first because it waits for calls in flight. Once it returns, close your backend, the object that reaches your browser:

```py
def close(self) -> None:
    super().close()  # first: it waits for calls in flight
    self.backend.close()
```

Closing the backend first would take it away from calls that are still running. The SDK's tool runner never closes the browser, so your own code has to do it, for example by opening the driver in a `with` block.